**Our deploy tooling prefers env vars over flags. Which options of the MCP tunnels `setup init` command have an environment equivalent?**

Two of them do. The Claude API base URL, normally given with `--api-url`, is also read from `API_URL`. That value is required and has no default, so provide it one way or the other. The tunnel to attach to, normally given with `--tunnel-id` as a `tnl_...` ID, is also read from `TUNNEL_ID`. This second one is optional: leaving it out creates a tunnel, or reuses an ID already stored in the output on a re-run. Separately from flags, the command reads its Workload Identity Federation credentials from `ANTHROPIC_*` variables such as `ANTHROPIC_FEDERATION_RULE_ID`. MCP tunnels on Claude Platform are in research preview.